**Troubleshooting Voyage AI API key setup**

When calls to Voyage AI embedding models are not working and you suspect the key, go through these checks. They concern the Atlas Embedding and Reranking API, MongoDB's HTTP service for Voyage AI models, and the official clients.

**Where did the key come from?** A model API key is created inside a MongoDB Atlas project. After signing up or logging in, you select **AI Model APIs** from the navigation bar, press **Create model API key**, enter a name, and confirm with **Create**. If yours was issued by the Voyage AI platform instead, follow MongoDB's documentation on migrating applications to the Atlas Embedding and Reranking API.

**Does the host match the key?** Atlas model API keys work with `ai.mongodb.com`. Keys that are scoped to a geography differ, and requests made with them go to that geography's endpoint.

**Is the TypeScript client configured for Atlas?** Voyage AI's official TypeScript client needs its `environment` option set to `https://ai.mongodb.com/v1` when the key is an Atlas model API key.

**Can the Python client see the key?** With no arguments, the `voyageai` client looks to the `VOYAGE_API_KEY` environment variable. Set it like this:

```bash
export VOYAGE_API_KEY="<your model API key>"
```

Passing the key directly is the alternative:

```python
import voyageai

vo = voyageai.Client(api_key="<your model API key>")
```

**Is the Python package recent enough?** Atlas model API keys call for `voyageai` version 0.3.7 at minimum. Running `pip install -U voyageai` upgrades it.